Before moving a wedding-planning app to a Claude 4.6 model, its developer audits the request code and finds an old trick. Every request ends with an `Assistant` turn that holds the first characters of the answer, so that vendor checklists always begin in the right shape.

That trick is called prefilling, and it cannot come along. Claude 4.6 and later models do not support prefilling the `Assistant` turn, and neither does Claude Mythos Preview. Code that targets any of them has to control the output format another way.

There are two replacements. Structured outputs works on models that support it, and it is the right choice if the checklists are JSON that follows a schema. System prompt instructions are the other route: the developer removes the partial `Assistant` turn and describes the checklist format precisely in the system prompt, as JSON, XML or a custom template.